**Sending Through Bird Compared with Owning Endpoints in Bird**

Bird's listing in the Claude marketplace describes two kinds of work that Claude can do through the Bird plugin. One is delivering communications. The other is acquiring the endpoints themselves, meaning the addresses, numbers and trunks that communications use. All capabilities below are as Bird states them.

| Channel | Sending | Owning |
|---|---|---|
| Email | Sent on Bird's own sending infrastructure and carrier connections, as SMS and WhatsApp also are | Claude claims a durable address for its agent in one call and answers what arrives there |
| Texting | SMS goes out over those same Bird systems | Claude buys a phone number, gets it verified for texting and registers the 10DLC campaign behind it |
| Calls | Placed on Bird SIP trunks | Claude sets up a SIP trunk and proves the caller ID with a real verification call |

On the sending side, Bird adds live events, pushed to every open browser and app over Bird Realtime, and says that Claude receives a delivery timestamp or the exact failure reason rather than a guess.

On the owning side, Bird says that addresses, numbers, trunks and the compliance behind them are all acquired in conversation. The plugin's tools include four for compliance: `compliance_identities_list`, `compliance_requirements`, `compliance_submissions_create` and `compliance_submissions_resupply`. Its account-related tools include `billing_plans_get`, `billing_plans_list` and `api_keys_create`.